Enterprise Frontier Safeguards, when an organization offers it to its own customers, determines how a customer-managed encryption key (CMEK) interacts with Access Transparency, the record of human access to covered content by Anthropic personnel. For the organization that carries those customers' traffic, attaching a key does not enable Access Transparency organization-wide. The feature turns on one workspace at a time. Because the first matching case applies and this one comes first, it takes precedence over the Claude Platform and Claude Enterprise cases.